For a working reference of how an Anthropic plugin is put together, the README of anthropics/claude-plugins-official points to `/plugins/example-plugin`. That example sits among the internal plugins that Anthropic's team members build and that the company maintains. All of those internal plugins are kept in a single folder of the GitHub repository, named `/plugins`.